**`not_connected` applies per app**

`not_connected` is the connection status of a customer who hasn't linked through the app in question, in Claude Platform OAuth linked billing (beta). Links don't carry over between your apps: a user profile linked only through another one, such as a separate test app, still isn't linked to this one. Requests that try to bill the profile get 403 `user_profile_billing_not_authorized`. While the status stays this way, a request can bill only you, by setting `bill_to: "self"` in `billing_policy`. Billing the customer becomes possible after they link through this app.